While adding support for background jobs to his team's Model Context Protocol (MCP) client library, a maintainer finds a passage about a job's lifecycle that he can read in two ways. He picked one reading and left a comment in his code, but he would like the wording settled for everyone.

His finding is input for the MCP Tasks and Events Working Group. Its scope includes stabilizing the `io.modelcontextprotocol/tasks` extension, which provides durable asynchronous execution, and promoting it into the core MCP protocol. That work explicitly covers collecting implementation feedback, resolving ambiguities, and evaluating proposed changes to the Tasks lifecycle. His unclear passage counts as an ambiguity, his experience counts as implementation feedback, and any fix he suggests to the lifecycle is for this group to evaluate. The extension's repository is `modelcontextprotocol/ext-tasks`, and the group's meetings are published at meet.modelcontextprotocol.io.